Server path issues in the Kotlin tutorial client for the Model Context Protocol (MCP) have a short checklist. Confirm that the path to the server script is correct, and switch to an absolute path if the relative one is not working. Make sure the required runtime is installed: java for Java, npm for Node.js, uv for Python. Verify the extension, which is `.jar` for Java, `.js` for Node.js and `.py` for Python. Windows paths need forward slashes or escaped backslashes; either format works.

```bash
java -jar build/libs/kotlin-mcp-client-0.1.0-all.jar C:/projects/mcp-server/build/libs/server.jar
java -jar build/libs/kotlin-mcp-client-0.1.0-all.jar C:\\projects\\mcp-server\\build\\libs\\server.jar
```